**Q: In the Zoom plugin for Claude, my understanding is that I should take endpoint paths from the Meetings reference file and treat the examples folder only as a guide to chaining calls together. Have I got that straight?**

Yes. In the partner-built Zoom plugin in anthropics/knowledge-work-plugins, the file `skills/rest-api/references/meetings.md` says it is meant for endpoint discovery and inventory. It directs readers to the rest-api skill's `../examples/` folder for orchestration patterns and states that the folder is not the canonical source of path names. The methods and paths in the Meetings reference are generated from the `paths` object of the official Zoom API Hub OpenAPI document, so look up a path name there rather than copying it from an example.